An investor reviewing developer tool companies asks whether adopting AI changed delivery speed or customer loyalty at any of them. Anthropic's case study of Mintlify, a developer documentation platform, reported changes in both. With Claude, Mintlify's team shipped features at 3-4x its previous rate. The time from feature request to deployment dropped from 3-4 weeks to 1-2 weeks. Customer retention improved by 15%. The case study described Mintlify's AI documentation assistant, which answers questions on customers' documentation sites, as a competitive differentiator that prospects specifically cited when choosing Mintlify. In the investor's notes, the shipping rate and the request-to-deployment time belong under engineering velocity and the 15% under retention, with all three credited to Anthropic's case study.